SEP-2322, the Multi Round-Trip Requests proposal for the Model Context Protocol (MCP) created on 2026-02-03, argued that its breaking changes were necessary. It noted that adoption of features built on server-initiated requests, like Elicitation, Sampling and ListRoots, was very low or blocked for many remote MCP servers and server-hosted clients. The cause it gave was the operational complexity of supporting SSE streams and server-side state.